**Claude made a figure for me in Claude Science and I need to know exactly what code and which packages produced it. The old desktop app had a Provenance feature for this. What's the equivalent?**

Open the figure and select **Details**. That shows you the code and the packages behind it. The same steps work for a table: open it, then select **Details**.

This is the alternative to Provenance, the feature of the closed Claude Science desktop app. Now that Claude Science runs inside Claude, you begin from the figure or table you want to trace, and **Details** is the label to look for.